Whether a bug report written in VS Code actually reaches Anthropic depends on how the Claude Code extension is connected. A user signed in to Anthropic over a first-party connection only has to submit; Claude Code then delivers the report to Anthropic. Users on a third-party provider, or with no Anthropic credentials, don't get this delivery. The feature that performs the send is the **Report a problem** flow (also reachable as `/bug` or `/feedback`), present in Claude Code v2.1.229 and later.